Sofia, a backend developer, spends ten minutes retyping a bug's history every time she hands work to Claude in Slack, although a colleague already documented it in another thread.

She can skip the retyping. Claude Tag, which is Claude tagged in from Slack, reads the thread it is tagged in, can search the workspace's public channels, and works with the channel's connections, the tools an admin linked for that channel. If the background already sits in a thread, a channel or a connected tool, Sofia can link to it and state the outcome in one sentence:

```text
@Claude take over the bug in the thread linked above. Fix it and open a draft PR.
```

Knowledge kept in DMs or only spoken aloud is invisible to Claude, so that kind of background still has to be written down.